**Q: My Zoom Video SDK frontend hits CORS errors when it asks my backend for a signature. What's the recommended setup?**

Use a same-origin proxy. The endpoint that supplies the signature (the JWT that authorizes a join) must be accessible from your frontend without CORS issues, and the Video SDK skill in the partner-built Zoom plugin (anthropics/knowledge-work-plugins) marks the proxy as its recommended option. An Nginx `location /api/` block forwards requests to your backend, with your own host in place of `YOUR_BACKEND_HOST`. The frontend then calls a relative URL on the same origin.

```nginx
location /api/ {
    proxy_pass http://YOUR_BACKEND_HOST:3005/api/;
    proxy_http_version 1.1;
    proxy_set_header Host $host;
}
```

```javascript
const response = await fetch('/api/signature', { ... });
```